Claude Opus 5.5 is an Anthropic language model and the first model in the Claude 5.5 family. Anthropic introduced it in the Claude changelog, where it compared the model with two others: it said Opus 5.5 performs at the level of Claude Fable 5.1 on most work and costs about 40% less to run than Opus 5 on typical workloads. No other model in the Claude 5.5 family came before it.